A comics publisher runs lettering, coloring notes and continuity checks as subagents in one multiagent Claude Managed Agents session with a spending cap. The status page reads the session-level stop reason to show "out of budget," and on one issue the label never appears although two subagents have paused at the cap.

Ordinarily, when the whole session pauses at its budget cap, a `session.status_idled` webhook fires and the stream's `session.status_idle` event carries `stop_reason: budget_reached`. There is one exception. If another thread is waiting on a tool ask, that wait outranks the cap at the session level, so the session-level reason is not `budget_reached`.

The status page needs more than that one value. Subscribe to `session.budget_reached`, which fires at most once per budget value, and to `session.thread_idled`, which fires for child threads waiting for input or paused at the cap.